**`inferenceIdpOidc` in Claude Code managed settings**

`inferenceIdpOidc` points Claude Code v2.1.347 or later at the identity provider that developers use to sign in to an LLM gateway with company accounts. It is set in `managed-settings.json` together with the gateway's address. An Okta example:

```json
{
  "env": {
    "ANTHROPIC_BASE_URL": "https://llm-gateway.example.com"
  },
  "inferenceIdpOidc": {
    "clientId": "YOUR_CLIENT_ID",
    "issuer": "https://YOUR_ORG.okta.com",
    "redirectPort": 53180
  }
}
```

Microsoft Entra ID differs in two ways: `redirectPort` is omitted, and `issuer` is `https://login.microsoftonline.com/YOUR_TENANT_ID/v2.0`.